The `portfolio-rebalance-review` skill in Claude for Financial Advisors, Anthropic's plugin for Claude Cowork, has one required input: the client or household name. Three further inputs are optional. The advisor may say which accounts to include, may supply the model portfolio or IPS (investment policy statement) targets if they are not on file, and may state whether the request is for analysis only or for a full rebalance prep.